**Q: I launched Claude Code on Amazon Bedrock, saw a notice about the model, and ended up on Sonnet when I expected Opus. What happened?**

That matches what Claude Code does when its built-in default model is unavailable, for example because the model isn't yet enabled in your account. On Amazon Bedrock and on Google Cloud's Agent Platform, Claude Code runs a startup check. If the default is unavailable, you see a notice and the session falls back to an earlier version of the default model.

Landing on Sonnet is the further step. When the default is an Opus model and no Opus version is available, the session falls back to the default Sonnet model. Run `/status` in your session to confirm which model you're on.